**Owner access, github.com, and a spend limit: what they unlock in Claude Code Review**

Suppose an admin has connected a GitHub account that owns a github.com organization, but no monthly spend limit exists yet. Two of three conditions are satisfied, which isn't enough. A limit has to be in place too, and it can be one for the Claude organization or one for Code Review. A personal GitHub account doesn't qualify in place of an organization. Together, these conditions allow an admin to cover the whole GitHub organization with Claude Code Review, using **Review runs** on its row in the **Repositories** table.